**Which host does the Claude Desktop app itself talk to for prompts and settings once it's connected to Claude for Government?**

The Claude for Government host carries both the app's configuration and its model inference, meaning the requests that the model answers. Allow Claude Desktop on every device to reach it. The host is the same domain name you use to access Claude for Government, and your Anthropic representative can confirm it. Connections use HTTPS on port 443, and you allowlist the host by name because its IP addresses are not published.

This rule covers the app's traffic to that host only. Browser sign-in and the app's downloads from `downloads.claude.ai` involve other hosts that you allow separately.